Sherif Mansour, Head of AI at Atlassian, is quoted in Anthropic's case study on the company assessing Claude: "The Claude models are better at following complex instructions consistently, especially where quality and trust matter a lot." The statement is his own view as a customer. Atlassian, which makes Jira and Confluence, uses Claude for the most complex and long-running of the AI work its customers ask for.